**Reading Claude's navigation as evidence about an Agent Skill**

Skill authors on Claude Platform have a source of feedback that no amount of planning replaces: the record of which files Claude opens while working. An Agent Skill consists of a main instruction file, `SKILL.md`, plus optional bundled files that Claude reads only as needed. Revisions should follow what Claude is seen to do with those files in practice, not what the author assumed it would do.

Four patterns deserve attention.

*Unexpected exploration paths.* Claude opens files in a sequence the author did not foresee. The layout may be less intuitive than it looked to the person who built it.

*Missed connections.* A reference points to an important file, and Claude does not follow it. The link may need more explicit wording or a more prominent position.

*Overreliance on certain sections.* One file is read again and again. That content is a candidate for the main `SKILL.md`.

*Ignored content.* A bundled file is never accessed. Two explanations are possible: the file is unnecessary, or the main instructions signal it poorly.

Each pattern suggests a cause without proving it, so the author weighs the likely explanation, edits the Skill and observes again.

Before any navigation happens, the Skill has to be selected. Its metadata holds a `name` and a `description`, and Claude relies on these two fields when deciding whether to trigger the Skill for the task at hand. That makes them particularly critical. They need to answer two questions clearly: what the Skill does, and when it should be used. Metadata that covers only the first question leaves out half of what it should convey.